**Issuer value for Claude Tag federated agent access**

The issuer that a gateway must expect on Claude Tag federated agent access tokens is exactly:

```
https://identity.anthropic.com/agents
```

The `/agents` path is part of the value. A verifier set to anything else rejects every token, including the one the console's connection check sends. Wrong values include the bare host, a different path, and the correct address with a trailing slash added.